**Q: Got my dataset and my prompt function. How do I kick off the grading with PromptEvaluator?**

Call `run_evaluation` on your evaluator. In Claude Academy's "Claude with Amazon Bedrock" course, this method of the Python `PromptEvaluator` class compares your prompt's output against expected criteria. With `evaluator` as the instance, the course's meal plan example calls it like this:

```python
results = evaluator.run_evaluation(
    run_prompt_function=run_prompt,
    dataset_file="dataset.json",
    extra_criteria="""
    The output should include:
    - Daily caloric total
    - Macronutrient breakdown  
    - Meals with exact foods, portions, and timing
    """
)
```

`run_prompt_function` takes your `run_prompt` function, which receives a test case's inputs and returns the model's response. `dataset_file` names the dataset, here `"dataset.json"`. `extra_criteria` holds additional criteria that guide the grading.